While studying an agent tutorial in which a pull request gets reviewed and merged, Tomás, a DevOps engineer, wonders what answers the agent's `gh` commands and where the pretend pull request's status is stored between steps.

The tutorial is `CMA_orchestrate_issue_to_pr.py`, a Claude Managed Agents cookbook in the anthropics/claude-cookbooks repository. Its example data in `managed_agents/example_data/orchestrate` includes `gh-mock`, a bash script that fakes the relevant `gh` subcommands. The directory is a self-contained mock of a maintainer workflow, and this script is the part that stands in for those subcommands.

State persists in the `.gh-state/` directory, so that is where Tomás should look to see what the mock has recorded. One file there is `.gh-state/pr_101.json`, which at the end of a healthy run shows the pull request as merged.